**We keep a spreadsheet of Claude model limits that someone filled in a while ago. Is there anything better to rely on?**

Yes, the Claude Models API. It returns live capability data for each model: the context window, the maximum number of output tokens, and support for features such as thinking, vision, effort and structured outputs. A spreadsheet, like any cached or static table of models, shows what was true when it was written, so query the Models API whenever you need current information. With the Anthropic Python SDK, one call fetches a model's record:

```python
m = client.models.retrieve("claude-opus-4-8")
m.max_input_tokens   # context window
m.max_tokens         # max output tokens
```

Feature support is on the same object, under `m.capabilities`.